A daily sales digest goes stale by the next morning, so a Java job might upload it to the Claude Files API with a one-day lifetime. One day is 86,400 seconds, counted from the upload. With the Claude Java SDK at 2.56.0 or later and no beta header, the job inserts `.expiresInSeconds(86400L)` after `.file(...)` and before `.build()`. Messages referencing the digest fail once it expires, though expiry does not guarantee deletion.

```java
FileMetadata digest = client.files().upload(
    FileUploadParams.builder()
        .file(Paths.get("/path/to/doc.pdf"))
        .expiresInSeconds(86400L)
        .build());
System.out.println(digest.id() + " " + digest.expiresAt());
```